**Checking connector status and role permissions in Claude Enterprise**

Is a connector turned on, what tools does it restrict, and who put it there? The beta Connectors API (Admin API, not offered with HIPAA readiness enabled) answers these questions for a Claude Enterprise organization's connectors, Anthropic-added ones included. The list comes from `GET /v1/organizations/connectors`, and a single connector from `GET /v1/organizations/connectors/{connector_id}`. To learn what every custom role permits on a given connector, append `/rbac_roles` to that second path. All three calls need the `anthropic-beta: ce-connectors-2026-09-16` header.